**Minimum infrastructure for running sessions on self-hosted Claude Managed Agents?**
*Server is installed. What else must exist?*

You need a `self_hosted` environment and workers deployed for it. Cloud environments from the hosted service aren't available on a self-hosted Claude Managed Agents server, and an attempt to create one returns a `400` error.

Workers poll an environment for work, and you should keep one polling every environment you use. The server won't warn you if you forget: a session starts even when no worker is present, then stalls at the first call that needs one, and no error is reported. If you have three environments, make sure each of the three has a worker polling it.